**Timeline: from trigger to candidate list in `supplier-quote-request`**

The `supplier-quote-request` skill belongs to Anthropic's Claude for Manufacturing plugin, a reference implementation that is not actively maintained. Its first eight steps produce an RFQ package, the documents that ask suppliers to quote a part.

**Step 1.** The work opens with a trigger, which is either a direct request to source a part or an approved flag from Chain 5 saying a supplier caused a nonconformance. (Chain 5 requires a human owner's approval before such a claim starts a sourcing action.) With a flag, the evidence travels onward, `evidence_against` and the competing candidates included. The purpose is to stop an exploratory search from being taken as a reaction to an established supplier failure.

**Step 2.** The drawing and specification are pulled and the revision is verified. The gate for restricted data, which covers ITAR or export-controlled material, takes effect before assembly of the package and does not wait until sending. The file `reference/hard-stops.md` describes this gate together with the revision hard stop.

**Steps 3 and 4.** Demand figures, delivery requirements and the quality clause list are added.

**Step 5.** Commercial terms are attached from the plant's configured standard. Five subjects are covered: payment, freight, packaging, liability and tooling ownership.

**Steps 6 and 7.** The response schedule and bid format are set, and everything missing is listed.

**Step 8.** Claude identifies candidate suppliers. It starts with the `### Approved suppliers` table in the plant's `## Plant context` configuration, matching on the commodity and stating the match. To these it adds ERP vendors that fit the commodity and the incumbent supplier for comparison, giving the requalification path for each. The label *not confirmed approved* goes on any vendor that the approved table does not contain.